**Which EFS role permanently deletes media versions**

Erasing media from a customer-held Amazon S3 bucket takes a role that can find object versions and delete them for good. In the Terraform setup file for Claude Platform's Enterprise Frontier Safeguards (EFS), that role may list versions and run `s3:DeleteObjectVersion` under the `media/` and `safeguards-data/media/` prefixes, and nothing more: it receives no permission on the bucket's KMS key. It is the media-erasure role, and its policy, `anthropic-media-erasure`, pairs `HardDeleteMediaVersions` with this listing statement:

```hcl
{
  Sid       = "ListMediaVersions"
  Effect    = "Allow"
  Action    = "s3:ListBucketVersions"
  Resource  = local.bucket_arn
  Condition = { StringLike = { "s3:prefix" = ["media/*", "safeguards-data/media/*"] } }
},
```